A project hook on shell commands can affect Claude Code's `/ship` in VS Code or the Desktop app when the repository is on GitLab, Bitbucket, or Azure DevOps and your branch is already on the remote. `/ship` then goes to the review, commits nothing, and shows no `/ship didn't commit or push` message, so you push the branch yourself. The same hook blocks `/steward`, the command that starts Claude following up on an open pull request, until you change the hook.